Sofia noticed that a code-review add-on in Claude Desktop behaved differently on Tuesday than on Monday, though she had installed nothing. Her company runs the app as a third-party (3P) deployment.

Automatic plugin updates explain it. Claude Desktop v7.37095.0 (2026-11-24) changed local Code sessions in third-party deployments to update plugins automatically from marketplaces that have auto-update on in Claude Code. Updated hooks and MCP servers run from the next session without asking. A withdrawn plugin can be removed along with its saved data. Marketplaces that are `allowedPluginMarketplaces` entries aren't affected.

Sofia can check whether the plugin's marketplace has auto-update on in Claude Code. To stop automatic plugin updates, set `disableAutoUpdates` or `disableNonessentialTelemetry` to `true`, or `userPluginMarketplacesEnabled` to `false`.